**Q: What does `Can not found tool: ... in this MCP Server` (`-32602`) mean when I'm working with Zoom?**

One of two things has happened: the requested tool does not exist on the active MCP server, or the request was sent to the wrong MCP surface. Zoom has separate servers for Zoom MCP, Zoom Docs MCP and Whiteboard MCP, so a request can land on the wrong one.

The Zoom plugin's troubleshooting guide for Claude recommends re-running `tools/list` and using the current tool names that the server exposes. If the request is specific to Zoom Docs, send it to the dedicated Docs MCP server at `https://mcp.zoom.us/mcp/docs/streamable`. If it is specific to Whiteboard, route it to the Zoom plugin's whiteboard skill.